`/oauth/authorize` on the Linear × Claude Managed Agents bridge has no login in front of it. Anyone who can reach the server could install the agent into a Linear workspace they administer, and every mention there would run a session on your Anthropic credentials. The gate therefore fails closed. With `LINEAR_ALLOWED_ORG_IDS` unset, the bridge serves only the first workspace to install. A later install from a different workspace gets a 403, its token is revoked, and its webhook events are ignored. The setup guide says to install your own workspace right after starting the server and check that the log line names it.